**Listing bundled resources in Agent Skills**

Listing bundled resources is something a dedicated Agent Skills activation tool can do when it returns a skill's content: it enumerates the supporting files (scripts, references, assets) in the skill directory. The tool should not eagerly read those files. The model loads a specific file on demand, with its file-read tools, when the skill's instructions reference it. For a large skill directory, the implementer can consider capping the listing and noting that it may be incomplete.